**Q: `auto_open.default_on` is in our manifest's `disabled_features`, yet some users' files still get marked to reopen Claude. Don't the lists merge?**

They don't. In the Claude for M365 add-ins, a `disabled_features` list returned by a bootstrap endpoint or by your own Entra claims replaces the manifest's list. List `auto_open.default_on` in every source that returns the key.

Check the Enterprise Admin Console too. You can't set this slug there, and if you turn off any other feature in the console, its list replaces the manifest's `disabled_features` for members who sign in to your organization. The slug then no longer applies to them.

Users can also turn auto-open back on under **Auto-open Claude** in settings, and an earlier **In files where you've opened Claude** choice stays in force on their device.